**Claude apps gateway behind a proxy, `NO_PROXY` set. Any way to have sign-in pass the identity provider's hostname to the proxy?**

Claude Code 2.1.331 added an environment variable for Claude apps gateways that does this:

```bash
CLAUDE_GATEWAY_IDP_CONNECT_BY_HOSTNAME=1
```

It works together with the gateway setting `oidc.use_proxy: true`. With both in place, sign-in requests hand the proxy the hostname of the identity provider (IdP), and they do so even when `NO_PROXY` is set. Note the two conditions: `oidc.use_proxy` has to be `true`, and the behavior applies to an IdP that uses `https`.